Factual lookup, conceptual reasoning, root-cause analysis and expected-value analysis were among the areas covered by one customer's trading-analysis evaluations. By that customer's account, a single model aced them nearly across the board, prompting the remark "We haven't seen this kind of performance before." Anthropic's Claude for financial services page carries the quotation, and the model evaluated was Claude Fable 5.